Similar platform names can hide a difference in where an agent's token spending is adjustable. Amazon Bedrock lists the adjustment for Managed Agents, while Amazon Bedrock (bedrock-runtime) lists it just for the Messages API. On Google Cloud, the Anthropic managed offering of Claude Models includes Managed Agents and the Google managed one does not. Neither Microsoft Foundry hosting, on Anthropic or on Azure, goes beyond the Messages API. Claude Platform on AWS and the Claude API both cover Managed Agents. In Managed Agents, this adjustment is the `effort` setting on the agent's model object or in a session's model override.